**Getting `TodoWrite` instead of the Task tools**

Claude Code, including sessions run through the TypeScript Agent SDK, supplies one of two task-tracking toolsets wherever such tools are available. The standard set is `TaskCreate`, `TaskGet`, `TaskUpdate` and `TaskList`. The alternative is the single `TodoWrite` tool, which replaces them when you set `CLAUDE_CODE_ENABLE_TASKS=0`. Availability itself depends on the model: from Claude Code v2.1.268 (SDK v0.3.268), models other than Claude Opus 4.7, Claude Sonnet 4.6, Claude Haiku 4.5 and earlier ones have these tools only after an opt-in.